Sentry's `HttpxIntegration` instruments HTTP calls by patching the `httpx` library, as does OpenTelemetry's `HTTPXClientInstrumentor` from `opentelemetry.instrumentation.httpx`. Version 1.x of the `anthropic` Python SDK uses the fork `httpx2` for its HTTP layer, so after an upgrade from 0.x these integrations silently stop seeing SDK traffic. An upgrade should search for all three strings to find the affected tracing setup.